# Reading a failed job log: eligibility list requests, line by line

A platform runs a job that fetches Anthropic's zero data retention (ZDR) eligibility list, which it uses to check its end customers. The job makes two beta requests on the Claude API: one lists versions and one downloads a version's file. Over its first week it logged these failures.

**Monday, listing: 403.** The credential didn't have the role these requests need. Developer or higher is required, and a 403 means the same on the download.

**Monday, listing: 404.** The terms had been accepted moments earlier, and access can take a few minutes. The team also confirmed that the credential belonged to the organization serving its end customers. Had the error persisted, or had `data` come back empty, the account team was the next stop. A platform whose end customers apply to Anthropic directly never gets the list and should expect this 404.

**Wednesday, download: 429.** Several workers each fetched the file. An organization may download five times a minute, and after that it waits 60 seconds. The job now downloads once per version and reuses the file for every end customer.

**Thursday, download: 404.** The remedy differs from Monday's: list the newest version again and download with the ID that comes back.

**Friday, listing: 503.** Either request can simply be tried again after this error.

The job stays on the Claude API even for traffic served on a cloud platform, because the list requests work nowhere else. A company that can't use the API asks its account team for the file and the version's ID.